Oluwaseun wants to volunteer on agent work in the Model Context Protocol (MCP) community. Before joining a call, he wants to know what is being worked on right now and who is leading each item.

The charter of the MCP Agents Interest Group lists two discussion topics. The first is the Agents Extension evaluation and recommendation, whose champion is listed as TBD (to be determined). The second is a two-level agent definition proof of concept, championed by GitHub users @LucaButBoring and @madhaviai. Both topics have the status In Progress, and neither has a target date. If Oluwaseun is drawn to prototype work, the two-level agent definition item has named champions to look for. If he cares more about whether an Agents Extension is needed to complement Tasks, the evaluation topic is the relevant one, though it names no champion yet.